Two teams at a lab-equipment supplier share one support assistant built on Claude Fable 5.2. One calls the Claude API, and the other calls Amazon Bedrock. Both want a declined question to get a second attempt on a different model rather than leave the customer with nothing.

A request that Claude Fable 5.2's safety classifiers refuse can be retried on another model in three ways: server-side fallback, the SDK middleware, or retry logic you write yourself. Platform decides part of the choice. Server-side fallback is a beta feature, offered on the Claude API and on Claude Models on Google Cloud (Anthropic managed). The Claude API team can adopt it. Amazon Bedrock isn't among those two platforms, so the other team has to look to the remaining options. A refusal is recognizable as an HTTP 200 response carrying `stop_reason: "refusal"`.